# Local sessions and the second step of the Claude Desktop import wizard

Claude Desktop on third-party (3P) keeps imported history in a local session store on the user's machine. The second step of its **Import from Claude** wizard, labeled **Claude & Code**, fills that store from sessions that are already on disk. The step depends on an administrator having enabled import through `claudeAiImport`, and it is turned off when `allowedOrganizationUuids` is set.

The wizard begins by scanning the machine for tasks and Code sessions that an earlier Claude Desktop install left behind. It lists the results, and the user decides how far back in time to include.

Sessions stored elsewhere can join the list, because the user may add any other folder that holds them. A backup is one example, and a folder copied from a different machine is another. Windows adds a restriction: the folder must be on a local disk. A network share or mapped network drive can't serve as the source, so its contents have to be copied to the computer beforehand.

Importing is a copy operation. The sessions are not moved, and the original history remains where it was.

Since the originals persist, the same folder can be added a second time. The wizard then passes over the sessions it marks as already imported and copies the remainder. Two kinds of repetition are still possible. A session that changed after its first import is copied again as a separate session, and a project can appear again with a number appended to its name, as in **Northwind (1)**. Claude Desktop versions before 3.1623.0 skip nothing and copy every session again.